A sales operations lead runs a weekly pipeline review on Zoom and wants Claude to save the follow-up notes as a shared document inside Zoom itself. She has the Zoom plugin installed, a partner-built Claude plugin in Anthropic's knowledge-work-plugins GitHub repository, and wonders which of its connectors handles documents.

The plugin's zoom-mcp skill says to use the dedicated `zoom-docs-mcp` server for both creating and retrieving Zoom Docs. This is one of the MCP servers bundled with the plugin, whose connectors are defined in `.mcp.json`. Before using the bundled servers, the plugin's README says to export bearer tokens for the Zoom surfaces Claude should use. The Docs token has its own variable:

```bash
export ZOOM_DOCS_MCP_ACCESS_TOKEN="your_zoom_docs_mcp_access_token"
```

Meeting lookups still go through the Zoom MCP retrieval tools, while the document work itself goes to `zoom-docs-mcp`.